**When can automated sync come back on?**

*I paused Argo CD's automated sync for our Kubernetes redeploy of the old self-hosted Claude Managed Agents release. Helm just succeeded. May I re-enable it right now?*

Not until two conditions hold: everything runs again, and the tool's source matches what you deployed. If Argo CD's source still describes the new release, update it first.

Pausing it beforehand was the right call. Automated sync in Argo CD, or in any similar tool that manages your deployment, can undo your changes and restart what you stop. A redeploy depends on both, since you edit values files and scale the dispatchers and servers to zero. Keep sync off for the whole procedure, including the sandbox chart deployment for each environment.